**Backwards compatibility of SEP-973**

SEP-973, a Model Context Protocol (MCP) proposal created on 2025-07-15, keeps existing implementations fully compatible. Its two new fields are both optional: `icons`, a list of images for display, and `websiteUrl`, the URL of an implementation's website. A client that ignores them falls back to existing behavior.

```typescript
icons?: Icon[];
websiteUrl?: string;
```